**When an MCP client sends information the server never requested**

A server may find an unfamiliar key among a client's answers, as in the fragment below. The recommended handling (SHOULD) is to regard such extras as optional parameters and to disregard anything unrecognized or unneeded. The rule applies to the `inputResponses` object, which carries client answers to server input requests, in Multi Round-Trip Requests, Model Context Protocol SEP-2322, created 2026-02-03. That proposal is Final and does not show later protocol changes.

```json
{
  "inputResponses": {
    "not_requested_info": {
      "action": "accept",
      "content": {
        "not_requested_param_name": "Information the server did not request"
      }
    }
  }
}
```